Notification service status is reported to a Zoom Meeting SDK app on Windows through one callback in the authentication interface, IAuthServiceEvent. Its declaration is guarded by `#if defined(WIN32)`, which does not make it optional: a Windows listener class has to implement it, according to the partner-built Zoom plugin's guide. The callback's signature is `onNotificationServiceStatus(SDKNotificationServiceStatus status, SDKNotificationServiceError error)`.